Vault credentials in Claude Managed Agents carry an `auth` object, and the launch-your-agent skill's CMA API reference shows three types. `static_bearer` takes `mcp_server_url` and `token`. `mcp_oauth` takes `mcp_server_url`, `access_token`, `expires_at` and `refresh`. `environment_variable` takes `secret_name`, `secret_value` and a `networking` setting such as `limited` with `allowed_hosts`.

```
{"display_name":"Linear key","auth":{"type":"static_bearer","mcp_server_url":"https://mcp.linear.app/mcp","token":"..."}}
{"auth":{"type":"mcp_oauth","mcp_server_url":"...","access_token":"...","expires_at":"...","refresh":{...}}}
```